Abandoning a bid that could have won and spending an evening on one that was already dead can come from the same error, which is confusing two words in a solicitation. A missed "must" usually obliges evaluators to reject the response. A missed "should" only permits them to lower its score. This account of how evaluators treat the two words comes from the go/no-go reference in the grant-rfp-writer skill, which ships in Anthropic's Small Business plugin.